Client-side fallback, the SDK middleware that retries a refused Claude Messages API request on other models you list, supports five models in beta on Microsoft Foundry (hosted on Azure): Claude Opus 5.5, Opus 5, Sonnet 5.6, Sonnet 5.5, and Haiku 5.5. Microsoft Foundry (hosted on Anthropic) has a longer list of twelve, so the hosting option determines which models the feature covers.